**I'm new to this. If I set the token number to 1000, will Claude write 1000 tokens? And how high can I go?**

Not necessarily 1000. In the beta Claude Messages API (`POST /v1/messages`), the body parameter `max_tokens` is a ceiling: it is the maximum number of tokens to generate before stopping. The model may stop before it reaches that number, so a shorter response is normal. The parameter is a number, and its minimum is 0. There is no single upper bound that holds everywhere, because different models have different maximum values for `max_tokens`. Check the maximum for the specific model you are calling before choosing a large value.